**Exercises with answers: `processed_at` in Claude Managed Agents**

Each event on a Claude Managed Agents session stream has a `processed_at` field, which receives an ISO 8601 time when the event finishes processing.

**Exercise 1.** A counter goes up by one for every `user.message` read from the stream. The user sent one message while the agent was busy, and the counter shows two. Explain.

*Answer.* The same event came through twice: with `processed_at: null` while it sat in the queue, and with a timestamp after the agent processed it.

**Exercise 2.** A status widget marks an event as pending on first sight and clears it on second sight. Name the event types that stay pending.

*Answer.* `user.define_outcome`, `user.custom_tool_result` and `user.tool_result`. They skip the queue, being processed on receipt, so the echo arrives with `processed_at` populated.

**Exercise 3.** Repair the widget.

*Answer.* Stop counting sightings and read the field. An event whose `processed_at` is populated the first time it appears counts as acknowledged right then.

**Exercise 4.** This TypeScript loop reads history after a reconnect, with a live stream already open. Which line is missing?

```ts
for await (const event of client.beta.sessions.events.list(session.id)) {
  seenEventIds.add(event.id)
  handle(event)
}
```

*Answer.* The guard for queued events:

```ts
for await (const event of client.beta.sessions.events.list(session.id)) {
  if (!event.processed_at) continue
  seenEventIds.add(event.id)
  handle(event)
}
```

An event in the history with no `processed_at` is still queued, and the stream delivers it once it is processed. Its ID stays out of `seenEventIds` so that the later delivery reaches `handle`.